A solo practitioner's client moved across the country and turned down other work because a business owner assured her of a position that then vanished. The lawyer wants to know what a claim built on that assurance requires. The matching template in the claim-chart skill of Anthropic's claude-for-legal Litigation Counsel plugin is promissory estoppel, with a baseline taken from Restatement (Second) of Contracts § 90. There are four elements: a clear and unambiguous promise, reasonable and foreseeable reliance by the promisee (the person who received the promise), actual reliance to the promisee's detriment, and injustice avoidable only by enforcing the promise. These are a starting list and not controlling law, so the lawyer confirms them against the jurisdiction's pattern instruction or statute before mapping.